**Incident review: large uploads tripped the Inference hooks breaker**

*Setting (illustrative).* A Claude Enterprise organization was enforcing Inference hooks, which hold requests for an allow or deny verdict from its AI security server. File checks (beta) were on, with **Send file content** enabled.

*What happened.* Members uploaded several large files, and the server refused the request bodies. Repeated refusals tripped the circuit breaker, which stops contact with the server and applies the **Failure handling** choice to every inspected request.

*Evidence.* **Recent errors** on the settings page showed entries like this:

```text
DlpWebhookStatusError · webhook_error · HTTP 413 · 1.3 MB
```

A `DlpWebhookStatusError` entry can carry the status that the server returned and the size of the body that Anthropic sent. The `webhook_error` category placed the fault at the endpoint or its connection; a fault inside Anthropic's systems would have read `DlpWebhookRelayError` · `relay_error` and would not have counted toward the breaker. The entries could not identify the files, because they never hold request content or the endpoint URL.

*Why it counted.* A usable reply is HTTP 200 with a valid verdict of at most 64 KiB, delivered inside the configured timeout. Any other status is a `DlpWebhookStatusError`, a slow reply is a `DlpWebhookTimeoutError`, and a bad or oversized 200 body is a `DlpWebhookResponseError`. All three count, except in shadow mode, where a deny blocks nothing and no error counts.

*Fix.* The team made the server accept the full request size, then turned **Enforce verdicts** back on to reset the breaker. Lowering **Largest file size (MB)** was the fallback.

*Follow-ups.* Copy the entries early, since only 10 are kept and the list empties an hour after the last failure. Don't close an incident on a clean panel alone: when Anthropic can't read its counters, it displays zero failures and no errors.